**Q: I run a gardening site, and my app uses Claude to answer from our how-to articles. I'd love clickable links to the articles it used. Do I have to work out the URLs myself afterwards?**

No, the citation hands them back to you. Send each matching article to the Claude API as a `search_result` block with citations enabled, with the article's web address as `source` and its name as `title`. Each `search_result_location` citation in the response returns that source and title. Use `source` as the link target and `title` as the link's label. For instance, a store's app that receives `"source": "help.example.com/returns"` and `"title": "How to return an item"` can display "You can start a return from the Orders page (How to return an item)", with the title linked to that address.